# Read and write pairs among Zoom classic OAuth scopes: a comparison

The classic scopes reference in the Zoom plugin's oauth skill (`partner-built/zoom-plugin` in `anthropics/knowledge-work-plugins`) lists the APIs associated with each Zoom OAuth scope. Three families show how reading and writing are divided.

| Family | Read scope | Write scope |
|---|---|---|
| Scheduler | `scheduler:read`, `scheduler:read:admin` | `scheduler:write`, `scheduler:write:admin` |
| SIP phones | `sip_phone:read:admin` | `sip_phone:write:admin` |
| Rooms Web | `room:read:master` | `room:write:master` |

**Scheduler.** Both read scopes are described as "View scheduler" and carry an identical list: list and get for schedules, scheduled events and availability, plus Get scheduled event attendee, Get user, List team, get routing response and Report analytics. The two write scopes, "Manage scheduler", also match each other. They insert, patch and delete schedules and availability, patch and delete scheduled events, and include Create shares and Single use link.

**SIP phones.** The read scope has one API, List SIP phones, for all users. The write scope enables, updates and deletes SIP phones, and List SIP phones does not appear under it. A third scope, `sip_phone:master`, applies to sub accounts and holds all four APIs.

**Rooms Web.** Both scopes apply to a sub account's Zoom Rooms information. `room:read:master` is tied only to List Digital Signage library playlist published rooms. `room:write:master` updates playlist published rooms, adds a digital signage image or video, updates an image or video file, and deletes a Digital Signage content item.

In all three families, no API is listed under both the read scope and the write scope.